An exception thrown at a property read, some lines after the request finished, can be traced to a default in the Anthropic C# SDK. If a Claude API response doesn't match the expected type, which is rare, the SDK stays silent until the property is directly accessed and then throws `AnthropicInvalidDataException`. To check the whole response earlier, take the result of `var message = await client.Messages.Create(parameters);` and call `message.Validate();` on it. The method to remember is `Validate`.